**The user typed something while my tool was running. Can it go into the history first?**

*Chat app on the Claude API. I append messages in arrival order, so their new message would land before the tool output.*

It can't sit there. The assistant message containing `tool_use` blocks (Claude's tool calls) must be followed immediately by the `user` message containing the matching `tool_result` blocks, with no messages in between. Hold the new input until the results are in place. Async tools don't lift the rule entirely: it still covers a call's first `tool_result` block, which answers the call before the slow tool finishes. Only the later blocks for that call are sent in later messages.